**Q: For an app that acts for individual Zoom users, I start in the Marketplace under Develop → Build App and choose plain "OAuth", correct?**

Correct. The Zoom plugin's Authentication Guide (`partner-built/zoom-plugin` in Anthropic's `knowledge-work-plugins` repository) gives that path for User OAuth 2.0: go to the Zoom App Marketplace at marketplace.zoom.us, click **Develop** → **Build App**, and select **OAuth**.

Three things then need configuring: the redirect URI or URIs, the required scopes, and the app information. A redirect URI is the callback address that Zoom sends the user back to after permission is granted, and the `redirect_uri` value in the authorization URL must match a registered URI.